**Google Drive, Calendar, or Gmail in Claude Tag's access list**

A Claude Tag Google connector gives Claude its own credential for reading documents, spreadsheets, calendar events, or email. Once that connector is live, the service's name shows up in the list Claude returns when someone posts the question below in a channel where the connector is on:

```text
@Claude what can you access from this channel?
```

Depending on which connector was added, the entry is Google Drive, Google Calendar, or Gmail.